**Q: The workstation definitely has a graphics card, but scvi-tools doesn't see it. How do I figure out what's wrong?**

According to the scvi-tools troubleshooting guide in Anthropic's bio-research plugin, an undetected GPU is caused by CUDA not being installed or by a version mismatch. Start the diagnosis in Python, where PyTorch reports whether CUDA is available, its own version, and its CUDA version:

```python
import torch
print(f"CUDA available: {torch.cuda.is_available()}")
print(f"PyTorch version: {torch.__version__}")
print(f"CUDA version: {torch.version.cuda}")
```

Next, check the CUDA installation on the system itself from a shell:

```bash
nvidia-smi
nvcc --version
```

The guide's solution after these checks is to reinstall PyTorch with a build that matches the system's CUDA version.